Developers at Bongani's company like to install their own mods, add-ons that hook into Claude Code. As the IT administrator, Bongani manages Claude Code for the organization, and he wants its managed rules to hold on laptops where people have installed mods themselves.

The relevant release is Claude Code 2.1.299 (October 14, 2026). It improved enforcement against user-installed mods for three things: managed permission rules, managed hooks, and organization MCP (Model Context Protocol) tool names.

Bongani's step is to get developers onto 2.1.299 or later, and each of them can confirm the installed version with `claude --version`. The same release also added a note in `/plugin` and `claude plugin validate` naming a mod's hooks that are skipped where an organization manages Claude Code, which helps him answer developers who ask why part of a mod doesn't run.